**Q: MCP TypeScript SDK v2, HTTP transport. How do I build the server for whoever is authenticated?**

Read the caller from the argument given to the server factory, the function that builds your `McpServer`. Behind `createMcpHandler`, the factory receives the request context, and `authInfo` can be destructured from it. The v2 guide in Anthropic's mcp-builder skill shows the form `createMcpHandler(({ authInfo }) => ...)`, which builds a server instance for one authenticated caller. This works because `createMcpHandler` calls the factory once per HTTP request, so each request gets its own instance. The factory should still return a new `McpServer` from every call.